An engineer at a logistics startup is building a dashboard that shows what an agent said, which tools it called and how many tokens each model call used.

Claude Managed Agents sends her client two relevant families of events. Agent events describe activity: `agent.message`, `agent.thinking`, `agent.tool_use` and `agent.tool_result`, `agent.mcp_tool_use` and `agent.mcp_tool_result`, and `agent.custom_tool_use`. `agent.thread_context_compacted` signals automatic context compaction, and multiagent sessions add `agent.thread_message_received` and `agent.thread_message_sent`.

Span events exist for observability. `span.model_request_start` and `span.model_request_end` mark model requests and come with `model_usage` token counts, which supply her per-call numbers. Outcome grading is tracked by `span.outcome_evaluation_start`, `span.outcome_evaluation_ongoing` and `span.outcome_evaluation_end`. Her transcript panel can draw on `agent.*` events and her token panel on `span.*` events.